Whether the current user of a Zoom web app has no breakout room, has one but hasn't joined it yet, or is inside one can be read from a single number. A value of 1 (UNASSIGNED) covers the first case, 2 (ASSIGNED_NOT_JOIN) the second and 3 (IN_BO) the third. The number is `attendeeStatus`, returned beside `roomId` and `name`:

```javascript
const { roomId, name, attendeeStatus } = response.result;
```

That `response` reaches the `success` callback of `ZoomMtg.BreakoutRoom.getCurrentBreakoutRoom`, the Zoom Web SDK method that the Zoom plugin for Claude's Breakout Rooms reference uses to check user status.